Content briefs and draft content each have their own group of tools in one Claude marketplace plugin. For drafts there are four: `generate_draft_content`, `get_draft`, `list_drafts` and `update_draft_content`. For briefs there are three: `create_content_brief`, `get_content_brief_insights` and `update_content_brief_insights`. Alongside them appear `get_content_score` and `update_comparison_pages`. The plugin that lists these nine tools is the Conductor MCP server, which can be added to Claude.